Thinking blocks can still appear in a Claude Sonnet 5.5 response after thinking has been turned off, because that is the form in which progress updates are delivered. The up-front reasoning is what goes away, and a tool-free request gets plain text back. This behavior belongs to the Messages API setting `thinking.type` with the value `"between_tools"`, which Claude Sonnet 5.5 takes when effort is no higher than `high`. Python SDK code writes it as:

```python
thinking={"type": "between_tools"}
```